A museum's audio-guide bot builds each request by gluing text together: instructions first, then visitor questions and earlier answers separated by the `HUMAN_PROMPT` and `AI_PROMPT` markers. Version 1.x of the `anthropic` Python SDK drops those constants along with Text Completions, the older prompt-string interface, so the string must become a Messages API request.

Each part has a destination. A single `f"{HUMAN_PROMPT} ...{AI_PROMPT}"` prompt becomes one `user` message. Instruction text placed ahead of the first `HUMAN_PROMPT` moves to `system=`. Alternating marked turns become alternating `user` and `assistant` messages.

```python
message = client.messages.create(
    model="claude-opus-5-6",
    max_tokens=256,
    system="You are a museum guide.",
    messages=[
        {"role": "user", "content": "Where do I start?"},
        {"role": "assistant", "content": "Begin in the east wing."},
        {"role": "user", "content": "What is there?"},
    ],
)
```